**Q: I noticed the analyst in the Chat SDK × Claude Managed Agents quickstart can't run shell commands. I suspect that's deliberate and has to do with it browsing the web?**

Your suspicion is right. Bash is disabled for the analyst because the agent reads untrusted web pages as part of its research, which it does with web search and fetch.

Turning it back on is among the extensions listed in the project's CLAUDE.md, with one condition: re-enable bash only with an approval surface. The project's `skill.md` takes up the reasoning under the heading "Why bash is off". Both files are in `managed-agents/chat-sdk` in the anthropics/claude-quickstarts repository.